Filling a tagged Go struct straight from Claude's answer is possible, in beta, with the Claude Go SDK's structured outputs support. Declare a variable of the struct type and hand over its address. The struct is turned into a JSON schema and transformed for the request, and after the call the variable holds the unmarshaled reply. The address goes in the `Schema` field of `anthropic.BetaJSONOutputFormatParam`, sent through `client.Beta.Messages.New`.

```go
type ContactInfo struct {
	Name  string `json:"name"`
	Email string `json:"email"`
}

var contact ContactInfo
_, err := client.Beta.Messages.New(context.Background(), anthropic.BetaMessageNewParams{
	Model:     anthropic.ModelClaudeOpus5_6,
	MaxTokens: 1024,
	Messages: []anthropic.BetaMessageParam{
		anthropic.NewBetaUserMessage(anthropic.NewBetaTextBlock("Extract: John Smith, john@example.com")),
	},
	OutputConfig: anthropic.BetaOutputConfigParam{
		Format: anthropic.BetaJSONOutputFormatParam{Schema: &contact},
	},
})
if err != nil {
	panic(err)
}
fmt.Printf("%#v\n", contact)
```